A channel setting in the Claude Tag API (beta, Claude Enterprise only) may report a `slack_workspace` as its origin, and yet Get Slack Workspace answers `404` when given that origin's ID. This happens with channels stored under a Slack Enterprise Grid's ID, which inherit whatever an owner stored on the Grid. The label says workspace, but the values are settings stored on the Grid, and you find them in claude.ai.